**Claude Tag setting: `enabled`**

`enabled` is the Claude Tag setting that says whether Claude is on. In the `settings` object of the Claude API's beta Set Up Slack Channel request it is optional and takes a boolean or null. Storing `true` on a Slack channel turns Claude on in that channel even when the channel's workspace stores `false`. Sending null clears the stored value.

```json
{
  "slack": {"channel_id": "C0456EFGH", "workspace_id": "T0123ABCD"},
  "settings": {"enabled": true}
}
```